Bidders at an online antiques auction connect from many kinds of laptops. The auction house's web developer would like the sharpest possible view of each lot, but she is unsure whether every bidder's machine can handle it and wants to ask before requesting it.

The Zoom Video SDK for Web provides `stream.isSupportHDVideo()`, which checks whether HD video is supported on the device. The Zoom plugin's video-rendering guide, in Anthropic's `knowledge-work-plugins` repository, runs this check before attaching video at `VideoQuality.Video_1080P`, the Full HD level:

```javascript
// Check if HD is supported on this device
if (stream.isSupportHDVideo()) {
  const hdElement = await stream.attachVideo(userId, VideoQuality.Video_1080P);
}
```

The 1080P request happens only when the device reports support. A separate condition also applies: HD video requires WebRTC mode, which she enables by passing `webrtc: true` in the options to `client.init()` during initialization.